Running a community center leaves Priya with an odd mix of questions in a single week. One concerns whether gentle exercise helps older members with joint pain, another whether after-school mentoring affects attendance, and a third how indoor air quality is measured. She would like one place to look for studies on all three.

Consensus, a connector that links Claude to peer-reviewed scientific literature, covers this range. It can be used to find studies on scientific, medical, health, and social-science questions. Priya's exercise question falls under medicine and health, the mentoring question under social science, and the air question under science. After adding Consensus from the Claude marketplace, she asks each one in plain language, and Consensus returns the most relevant studies.